`Anthropic\Client`, `Foundry\Client` and `MantleClient` each look for their own kind of credential in the Anthropic PHP SDK.

- `Anthropic\Client` (Claude API) reads `ANTHROPIC_API_KEY`, or uses another configured credential such as an `ant auth login` profile.
- `Foundry\Client` (Microsoft Foundry) reads its key from `ANTHROPIC_FOUNDRY_API_KEY`.
- `MantleClient` (Amazon Bedrock) reads AWS credentials from the environment, and that needs an additional package:

```bash
composer require aws/aws-sdk-php
```